**Why telemetry stayed off after Claude Desktop v1.24012.0 on a bootstrap deployment**

An administrator of a third-party (3P) deployment might have found telemetry disabled after the 2026-07-21 update if the bootstrap server had never explicitly turned it on. Starting telemetry in the off state had earlier been limited to FedRAMP hosts, and v1.24012.0 widened it to bootstrap-server deployments in general. Error and usage reporting could also be switched off through bootstrap configuration from that version. The change behind this behavior was Claude Desktop's disabled-by-default telemetry for bootstrap-server deployments.